Managed Agents resources in a Terraform-created Claude API workspace need two configurations with the Anthropic Terraform provider. Configuration one creates the workspace together with a federation rule for it. Configuration two runs with a credential for the new workspace and manages the Managed Agents resources. Folding both into one `terraform apply` doesn't work: the provider authenticates before it plans, and the credential is what determines the workspace.